An on-call engineer, Sofia, connected Datadog to Claude Tag with an API key. In each incident thread in Slack she still pastes the same notes explaining which endpoints to call for which question.

Those notes belong in a plugin. A Claude Tag plugin is a packaged set of skills, which are reusable instructions for working with a specific tool or following a specific process. The connector and the plugin do different jobs. The Datadog API key makes the API reachable, and a Datadog plugin tells Claude which endpoints answer which questions.

An admin adds the plugin wherever its connector applies, so the credential arrives with directions for using it. One way is on the channel's page: under **Claude's access**, click **Add**, select **Plugin**, pick it, and click **Add**. The plugin applies to new threads only, so Sofia starts a fresh one.